A freelance web designer has just installed a context meter for Claude Code and opens a session. Before typing anything, he sees the line above the prompt report 0% and wonders whether the install failed.

That reading is expected from Token Weather, the Claude Code mod in the anthropics/claude-code-playground repository. Before the first response in a session, its band reads 0%, because no response has reported usage yet.

The reason lies in what the mod measures. It calls `$.session.usage()` and reads `context`, where `tokens` is the input tokens that the last response was answered over and `percent` is `tokens` over `window`, the model's context window. The `session.start` hook takes a first reading so that the band shows before the first turn, when there is no response to count. He can send a prompt, and the band updates after that turn.